Farid, a backend developer at a media company, is exporting every automation identity in his Anthropic organization to an asset database. His loop counts upward, requesting page 1, then 2, then 3, and stops when a batch looks short.

The Claude API's List Service Accounts endpoint, `GET /v1/organizations/service_accounts`, paginates with a cursor instead. Each response has a `next_page` value, an opaque string that is passed back unchanged. Farid sends it as the optional `page` query parameter of the following request and repeats until `next_page` is null, which means no more results exist.

```bash
curl -G https://api.anthropic.com/v1/organizations/service_accounts \
    --data-urlencode "page=$NEXT_PAGE" \
    -H 'anthropic-version: 2026-10-21' \
    -H "Authorization: Bearer $ANTHROPIC_API_KEY"
```

`NEXT_PAGE` holds the previous response's cursor. The Bearer token must be an OAuth access token with the `org:admin` scope; Admin API keys are not accepted.